Suppose a team needs a chat assistant that explains what the company sells, steers wandering conversations back to the business, and produces a quote when a customer wants one. The quoting calls for tool use, since Claude asks for a quote generation tool to be run and then reports what came back. Anthropic covers all three goals in one Claude Platform guide, called Customer support agent.